# Glossary: threads in a Claude Managed Agents session with async tools

These entries apply to the Claude Managed Agents beta (header `managed-agents-2026-04-01`) when async tools are in use and a session has more than one thread.

**Advisor's thread.** The thread of an advisor model that another thread consults. Async tools don't apply to it. The consulting thread remains `running` in the meantime, and a message can wait until the advice is in.

**Archived thread.** For a workflow run, the state that makes late answers fail. After the server archives a run's thread, a result that you send for one of its closed calls can return 400.

**Evaluation thread.** The thread of an outcome evaluation. Like an advisor's thread, it is outside the reach of async tools.

**Final reply.** A subagent's concluding answer to the primary thread. It is held until the subagent's turn ends, although the subagent can send a message earlier.

**Reminder.** A nudge from the server to a subagent that has read a script's output and is waiting without replying to the primary thread. The server can send it once, at the price of an extra model request.

**Run's thread.** The thread of a workflow run. It obeys the subagent thread rules and adds two:

- Any stop that isn't caused by the budget fails the thread. Its scripts end and its open calls close, even those waiting for your answer.
- Success also clears the thread. When the server accepts the thread's result, its scripts end and their calls close.